**The `coding-agent` example (Anthropic Terraform provider)**

`coding-agent` is a Claude Managed Agents example in anthropics/terraform-provider-anthropic, stored at `examples/managed-agents/coding-agent/`. It creates an agent with MCP servers, a vault, a skill, a memory store, and a custom tool. The configuration is complete, so it can be copied and run with the Anthropic Terraform provider, and it needs an API key or profile for the target workspace.